A real-estate listing writer builds its customer tag by joining strings, and a bug leaves the value cut short. Requests to Claude that worked yesterday now come back with a `400`, on both clouds that the product uses.

The tag is a user profile ID, the value that ties a request to one end customer. Claude Models on Google Cloud (Google managed) rejects a malformed ID with a `400`. Amazon Bedrock does the same on the requests that can carry a user profile ID.

To debug, inspect the value where each platform expects it: the `anthropic-user-profile-id` header on Claude Models on Google Cloud (Google managed), and the request body on Amazon Bedrock. Send the ID of a user profile that you created, unaltered. Once the `400` disappears, remember that success on these two platforms doesn't confirm that the ID matches one of your profiles.